**I assumed the MCP deprecation policy also explains when a spec version goes from Draft to Final. Doesn't it?**

No, those are two separate lifecycles. The Model Context Protocol (MCP) Feature Lifecycle and Deprecation policy governs individual features of the MCP core specification: protocol messages, capabilities, transports, schema types, and normative behavioral requirements. Each of those features is Active, Deprecated, or Removed.

Draft, Current, and Final describe revisions of the specification document as a whole, and that revision lifecycle is defined in the MCP versioning guide. To learn whether a particular transport or capability is on its way out, apply the feature lifecycle policy. To learn how a whole revision advances, use the versioning guide.